A staging lead is tired of approving every access request by hand, but she worries that a persuasive agent could talk an AI approver into anything.

The openshell-policy reference (anthropics/claude-quickstarts) offers a Claude reviewer, enabled with `review.mode: claude`, and limits it by design. It is optional, and it runs only after the deterministic gates, such as OpenShell's prover checking the proposal against the ceiling, the signed maximum access for that kind of agent. Its input marks the requesting agent's rationale as untrusted.

The reviewer approves, narrows or rejects. Narrowing is carried out as a rejection whose reason says what to ask for. It cannot approve anything outside the ceiling. It also cannot approve past OpenShell's risk findings unless an operator allows that, and this allowance covers only the risk findings, not the ceiling.